**Code review asked for one error branch per exception type, but this is Go**

*A reviewer who mostly writes C# commented on my Claude API pull request: "catch the not-found and rate-limit types separately." I can't find those types in the Go SDK. Am I importing the wrong package?*

Your import isn't the problem. The C# SDK does have a class per HTTP status, such as `AnthropicNotFoundException` and `AnthropicRateLimitException`, but the Go SDK for the Claude API doesn't follow that design. Every non-2xx response, whether it is a 404, a 429 or a 500, comes back as the same type, `*anthropic.Error`. You can still give the reviewer separate handling per category: unwrap the error with `errors.As` and switch on the `StatusCode` field of the `*anthropic.Error`.